`plugin_id` is the path parameter of List Plugin Shares in the Claude API's Plugins API, which is available to Claude Enterprise organizations only. It is a string holding the ID of the Plugin whose shares are listed, and the ID is prefixed `plugin_`. With an example ID filled in, the request line reads:

```
GET /v1/organizations/plugins/plugin_01JyHfbRkZvD1gW7oTqXc3Ne/shares
```